Task budgets suit agentic workflows in which Claude makes multiple tool calls and decisions, finalizes its output, and only then waits for the next human response. The feature, in beta on Claude Platform under the header `task-budgets-2026-03-13`, supplies an advisory token allowance for that loop. Two situations point toward using it: a long-horizon task where a model such as claude-opus-5-5 should regulate its own token spend, and a workload with a predictable per-task ceiling on cost or latency.